# Troubleshooting: a proxy setting in Claude Desktop on 3P has no effect

This entry covers the two proxy keys of Claude Desktop on 3P: `egressProxyUrl`, which names a single HTTP proxy, and `egressProxyPacUrl`, which names a proxy auto-config (PAC) file.

**Symptom: the bootstrap server returns the key, yet the app does not use the proxy.**
Both keys are labeled MDM only. Claude Desktop reads them from an MDM (mobile device management) profile or from the local configuration file and ignores them in a bootstrap server's response. Move the key to one of those two places.

**Symptom: you can't find the proxy setting in the Admin Console.**
Neither key is available there.

**Symptom: the proxy URL is rejected.**
Compare the value of `egressProxyUrl` with this rejected form:

```json
{ "egressProxyUrl": "http://user:pass@proxy.example.com:8080" }
```

Embedded credentials (`user:pass@`) are not accepted. SOCKS proxies are rejected as well. Supply an HTTP proxy address with no credentials in it:

```json
{ "egressProxyUrl": "http://proxy.example.com:8080" }
```

**Symptom: after you deployed the proxy key through MDM, some values set by the user or a server stopped applying.**
Check whether the MDM profile holds only app-behavior keys. When either proxy key is in such a profile, the app ignores user or server values that could undo that key. If your organization uses any of those values, set them in MDM.